**Q: We already have a script that runs our Claude app over test cases and scores it. Do we have to throw it out for the claude-api skill's scaffold before we start iterating?**

Keep your runner. The skill's `runner-scaffold.mjs` is the starting point only for projects that have nothing to adapt. What you should do is check your script for the scaffold's properties before a hillclimb loop starts, that is, before repeated rounds of changing the app and re-measuring it. Look for things such as rep-aware filenames with resume, backoff, a per-case wall-clock ceiling, a failure sidecar, and a harness-integrity gate that refuses to run when the harness files have changed until the user re-approves.